# Questions and answers: spending limits and stopped Managed Agents sessions

These answers cover Claude Managed Agents, which is in beta under the header `managed-agents-2026-04-01`. Code is for the Python SDK.

**How can a client tell that the budget stopped the agent?**
Every stop that leaves the agent waiting for input arrives as a `session.status_idle` event, and `stop_reason.type` names the cause. The value `budget_reached` means the session's tracked list cost has reached its budget. The other values are `end_turn`, for a turn that the agent finished or that you interrupted, and `requires_action`, for tool calls that need an answer from you.

**Will a new message get the agent moving again?**
After `end_turn` it will, because a `user.message` event starts or continues the agent's work:

```python
client.beta.sessions.events.send(
    session.id,
    events=[
        {
            "type": "user.message",
            "content": [{"type": "text", "text": "Summarize the repo README"}],
        },
    ],
)
```

After `budget_reached` it will not. No event that you send resumes a session paused at its budget.

**What does lift a budget pause?**
Either remove the budget or change it to a value above the list cost already consumed. The paused work then resumes automatically. The budget amount is in cents, so "500" means $5. A new value that is not above the consumed cost does not meet the condition.

**How do I see that workflow runs restarted?**
On resuming, the session emits one `workflow_run.status_running` event for each workflow run that the budget paused.

**One run produced no such event. Why?**
Check whether an interrupt paused it. A run paused by an interrupt stays paused even after the budget is raised or removed.